# Worked example: saving a summary to Google Drive with one approval

Priya has connected her Google account to Claude through the Google Drive connector, which lets Claude search, read, and create files in her Drive. She wants a summary of a design brief saved as a new file, and she wants to approve the file's creation herself.

**Turning the connector on.** In a new conversation, Priya selects **+** at the lower left of the message box. She finds **Google Drive**, which is listed under **Connectors** or **Plugins**, and turns it on.

**Setting the mode.** Her message box has a **Permission mode** setting, so she selects **Manual** before requesting any change. The same option can be labeled **Manually approve**. In Claude for iOS and Android, she would select **+** to reach this setting.

**Reading.** She writes, "Find the design brief for the onboarding project in my Drive and summarize the open decisions." Claude searches and reads without asking. Staying in the same conversation, she asks about one detail in the brief, then moves to another file: "Read the Q3 budget spreadsheet and tell me which lines are over plan." She could also ask which files she has worked on in the last week.

**Creating.** Next she sends, "Create a file in my Drive with the summary you just wrote." The connector's tools that make changes start at **Needs approval**, and she has left that setting alone, so Claude asks first. Priya reads the request and selects **Allow once**.

That selection covers this one change only. When she later requests a second file, Claude asks for approval again.